"Starts a helper agent." That is nearly all the tool description says in a security-scanning agent whose other prompts encourage handing off work, and Claude Fable 5.2 launches more subagents than the scans require. The developer has decided to rewrite the description and needs to know what belongs in it.

Three things should be covered:

- what a subagent adds to the cost of a session
- when delegating is worth it and when it isn't
- how the model should brief a subagent that it starts

Should Claude Fable 5.2 keep delegating too much, expand on what a subagent costs in this particular harness, then test the change. Anthropic compared two versions at `high` effort: the longer description, focused on cost, produced roughly half as many subagents as the shorter one. The wording should be adapted to the scanner's own requirements.